"Setting up" a channel has a narrow meaning in the Claude Tag API, the Claude Enterprise-only beta for managing Claude Tag (Claude answering mentions in Slack). The operation assigns the Slack channel an ID within the API and saves the settings sent with the request. It stops there: Claude is not added to the channel in Slack as a result of setup.